Between lectures, a nursing student called Tomás opens the App Store on his iPhone because he suspects that his Claude app is behind. He looks over the first screen, sees nothing about apps waiting for a newer version, and nearly gives up.

Pending updates for Claude for iOS are two moves away from that screen. Tomás taps the "My Account" button, or his photo, at the top of the App Store screen. Then he scrolls down, which shows the pending updates. Tapping "Update" next to Claude for iOS there updates the app to the newest version. The case differs for someone using Claude for Intune, the managed version of Claude for iOS for Enterprise plans: if their organization installed it through Intune, their IT team controls when it updates.